If a direct Console link to a Claude Managed Agents session comes back with a 404, the sessions list is the fallback. That safeguard accompanies a URL pattern that still needs checking the first time someone clicks it. The pattern, which the launch-your-agent skill for Claude Code records in `cma-api.md`, places the workspace first and the session id last:

```
…/workspaces/<workspace>/sessions/<SESSION_ID>
```